Over 30% more submissions reviewed, and quotes issued 55% faster, were the gains that underwriters had achieved as of March 31, 2026 in one of AIG's largest North American businesses, Lexington Middle Market Property. Anthropic's case study "Reinventing commercial underwriting" reports these numbers and names the tool that enabled them: Underwriting by AIG Assist, which AIG started building with the Claude 2.0 model.